An error appears where a courier startup's developer hoped to see `OK`. He had issued a server certificate from his own new certificate authority (CA) for a Claude Enterprise MCP tunnel on Helm, then ran this from the directory holding the new `ca.crt`:

```bash
kubectl -n mcp-tunnel get secret mcp-tunnel -o jsonpath='{.data.tls\.crt}' | base64 -d |
  openssl verify -no-CApath -no-CAstore -CAfile ca.crt &&
  kubectl -n mcp-tunnel rollout restart deployment/mcp-tunnel &&
  kubectl -n mcp-tunnel rollout status deployment/mcp-tunnel
```

Without `OK`, he revokes nothing. He fixes any setup error and repeats the issuing step, leaving the old Secret name in his records as it was. When the check passes in each cluster, the restart follows, and he waits for the rollout to end and for `kubectl -n mcp-tunnel get pods -l app.kubernetes.io/component=gateway` to list no old pod. Docker Compose installs pipe `data/tls.crt` into the same `openssl verify` command.